**Session history in Claude Managed Agents**

Session history in Claude Managed Agents (beta) is stored on Anthropic's servers until you delete the session. It is kept outside the sandbox by design. Three things limit it: the API keys for the workspace, the Developer and Admin roles in the Claude Console, and session deletion. Environment networking, which limits `bash` and file tools in the sandbox, is a different control from these.